**Q: Redeemed a fallback credit token and still got charged for the refused call. Did something break?**

Nothing broke. Fallback credit, a beta on the Claude Messages API, changes the price of one thing: the tokens the refusing model read from its prompt cache, which the retry bills at the read price. The refused request and the retry's remaining tokens are billed normally.

Take 100,000 cached tokens and a fallback model whose input price is $5 USD per million tokens. Caching them again costs $0.625 USD without the token and $0.05 USD with it. Those figures belong to that example alone, since the price of a cache read differs by model. Work out your own savings from the fallback model you use.